**MCP group charter: contents**

A group charter in the Model Context Protocol (MCP) community records five things about a working group or interest group and nothing more: its mission, scope, leadership, membership and operations. It does not restate the rules in MCP's "Working Groups and Interest Groups". Those rules apply to every group already, so the charter leaves them out and keeps to the details of the one group that it describes.